Getting a skill to trigger well, so that Claude uses it on the right occasions, is handled apart from the main loop of drafting, testing and rewriting. The `skill-creator` skill in Anthropic's anthropics/claude-plugins-official repository suggests doing this optimization once the skill is finished, though it says the order is flexible. For that purpose it has a whole separate script, called the skill description improver.